`SetEvent()` registers an event listener with a Zoom Windows Meeting SDK service, but calling it does not guarantee that callbacks execute. When they never do, the Zoom plugin's troubleshooting guide names four things to check. The Windows message loop must be running. The listener pointer must still be valid, not deleted prematurely. The listener must be set before SDK methods are called. It should also be allocated with `new`, because the SDK manages its lifecycle.

```cpp
AuthServiceEventListener* authListener = new AuthServiceEventListener(&OnAuthComplete);
authService->SetEvent(authListener);
```